**Skills from MCP servers in Claude Code**

Skills from MCP servers became generally available in Claude Code 2.1.353, released on December 18, 2026. These are skills that an MCP server supplies to Claude Code. To see whether an installation has reached the release in which they became generally available, print the installed version:

```
claude --version
```